**Step-by-step help with legal tasks in Claude**

Someone who needs step-by-step instructions for installing Anthropic's legal plugins, reviewing contracts, triaging non-disclosure agreements (NDAs), or running legal research workflows with Claude has a set of guides written for those tasks and others. Anthropic's "Claude for the legal industry" points readers to them under its resources, where they appear as the legal tutorials on Claude.com.